In the default framework of the launch-review skill (product-legal plugin, Anthropic's claude-for-legal repository), used when a team has no framework of its own, each category has a key question and an auto-skip condition. Category 1, contractual commitments, asks whether the launch conflicts with a customer-facing promise such as ToS (terms of service), an SLA (service level agreement) or marketing, and is skipped with no customer-facing changes. Category 2, privacy, asks about new data collection, purpose or sharing, and is skipped with no data changes. Category 3, security, asks about new attack surface, data at rest or access patterns, and is skipped for UI-only work with no backend change.